An "at least" label over a conservative floor is how Claude marks a counterfactual band ("what it would have been") that cannot be measured; a point estimate must never be presented as a measurement. Where the band can be computed, it serves as the comparison for the incident metric. The alternative comparison is a dashed grey overlay of the same weekday from a reference week before the incident. This comparator rule comes from the volume graph spec in `references/charts.md` of the claude-tag-oncall plugin for @Claude Tag.